The CoinMarketCap plugin in the Claude marketplace has two tools with "skill" in their names: `find_skill` and `execute_skill`. They open the plugin's list of 22 tools, with `execute_skill` first and `find_skill` second, ahead of entries such as `get_crypto_info` and `get_crypto_latest_news`. The marketplace page gives both by name without a separate description of either one.